**Q: I know I should hide credentials from scripts in my Claude Managed Agents setup, but with our architecture I can't. How do I stop a script from approving its own tool call?**

Make your own record the authority. When API keys, Claude API access tokens or a self-hosted worker's cloud credentials stay within a script's reach, the script can send a `user.tool_confirmation` for its own call. The Python reference custom tool loop would take that event as the decision if it's the first one processed.

The fallback has two steps. First, record your user's answer before you send it to the session. Second, for a call whose `evaluated_permission` is `ask`, meaning it needs approval, run the tool only if your record allows it.